A solar-panel monitoring firm is designing a database table for the launch history of its recurring analysis agent. The developer needs to store when each launch was due, when it was recorded, which agent version was involved and what went wrong.

The deployment run object in Claude Managed Agents (beta header `managed-agents-2026-04-01`) holds all of that. One is written for every trigger of a scheduled deployment. A failed run looks like this:

```json
{
  "type": "deployment_run",
  "id": "drun_01abc124",
  "deployment_id": "depl_01xyz",
  "trigger_context": { "type": "schedule", "scheduled_at": "2026-05-09T00:00:00Z" },
  "session_id": null,
  "error": { "type": "environment_archived_error", "message": "environment `env_01abc` is archived" },
  "agent": { "type": "agent", "id": "agent_01ghi789", "version": 3 },
  "created_at": "2026-05-09T00:00:01Z"
}
```

`trigger_context.scheduled_at` gives the due time and `created_at` the record's timestamp. `agent` supplies `type`, `id` and `version`, and `deployment_id` links back to the deployment. On a successful run, `session_id` names the created session.